# Briefing: the layout rules in the Resume Generator demo's docx skill

**What the file is.** Anthropic's `claude-agent-sdk-demos` repository on GitHub includes a Resume Generator demo, which researches a person by web search and writes a resume as a Word document. Its docx skill contains `resume-generator/.claude/skills/docx/docx-js.md`, the "DOCX Library Tutorial", a guide to producing `.docx` files from JavaScript or TypeScript with the `docx` library.

**How it is meant to be read.** The tutorial opens with an instruction in bold: "Important: Read this entire document before starting." It warns that corrupted files or rendering issues may result from skipping parts of it.

**Visual principles.** For professional-looking output, the tutorial advises:

- Build a hierarchy from font sizes, descending from titles to headers to body text.
- Put space around paragraphs with the `before` and `after` spacing values.
- Hold back on color, and default titles and headings to black (000000) and shades of gray.
- Keep margins consistent.

**Margins in code.** Margins are a property of each entry in a document's `sections` array. The value 1440 corresponds to 1 inch, the margin that the tutorial treats as standard:

```javascript
properties: { page: { margin: { top: 1440, right: 1440, bottom: 1440, left: 1440 } } }
```

**Headings and the table of contents.** When a document redefines Word's heading styles, each one should state an `outlineLevel` in its paragraph settings so that a table of contents works correctly. Counting starts at zero: a first-level heading (H1) takes `outlineLevel: 0`, a second-level heading (H2) takes `outlineLevel: 1`, and deeper levels continue the pattern.

```javascript
paragraph: { spacing: { before: 240, after: 240 }, outlineLevel: 0 } // Required for TOC
```